`diff:viewDetails` was the Claude Code keybinding action that opened the selected file's diff before v2.1.283. In those versions `Enter` triggered it in the diff viewer's file list, and that list ignored `Select` bindings. If your `keybindings.json` binds `diff:viewDetails`, the binding keeps working in the file list as `select:accept`. The viewer concerned is the earlier one, opened by `/diff` outside fullscreen rendering with the `cc-plugin-diff` mod disabled.